A founder has an agent demo that works on her laptop, yet her engineers estimate months before customers can touch it. She asks where the time goes, and whether anyone has tried to remove that work.

Anthropic named this problem as its reason for Claude Managed Agents, announced on April 8, 2026. By Anthropic's account, shipping a production agent required sandboxed code execution, checkpointing, credential management, scoped permissions and end-to-end tracing, which added up to months of infrastructure work before users saw anything. Teams also had to rework their agent loops for every model upgrade. Managed Agents combines an agent harness tuned for performance with production infrastructure, and Anthropic claimed that this takes teams from prototype to launch in days rather than months, getting them to production 10x faster.